**If I log in to a website inside Claude's cloud browser and give it back, does my login end there?**

No, the login carries over. After you sign in to a site in the cloud browser, Claude remains signed in to that site within that chat or task, and it can act as you there.

To prevent this, sign out before handing the browser back, both from the site and from any account you used to get in, such as Google or Apple. Do it first, because closing the browser's panel or reaching the time limit also returns control to Claude. The cloud browser runs on Anthropic's servers and is a beta feature rolling out gradually on Pro, Max, and Ultra plans.